# Lab exercise: walking through pages of Message Batches in synchronous Python

**Goal.** List Message Batches (groups of Messages API requests submitted together) with the synchronous client of the Anthropic Python SDK, first automatically and then by hand. List methods in the Claude API are paginated, meaning that results come back one page at a time.

**Step 1: collect everything.** Put the list call directly in a `for` statement.

```python
from anthropic import Anthropic

client = Anthropic()

all_batches = []
for batch in client.messages.batches.list(limit=20):
    all_batches.append(batch)
print(all_batches)
```

No cursor handling appears in this code, because the SDK requests additional pages as the loop needs them. The loop covers items across all pages.

**Step 2: inspect one page.** Assign the result to a variable and read its attributes.

```python
first_page = client.messages.batches.list(limit=20)

print(f"next page cursor: {first_page.last_id}")
for batch in first_page.data:
    print(batch.id)
```

Here `.data` holds this page's items, and `.last_id` is the cursor for the next page.

**Step 3: advance one page.** Check first, then fetch.

```python
if first_page.has_next_page():
    print(first_page.next_page_info())
    next_page = first_page.get_next_page()
    print(len(next_page.data))
```

`.has_next_page()` reports whether more results exist, `.next_page_info()` shows the details that will be used to fetch them, and `.get_next_page()` performs the fetch. The last line prints how many items the second page contains.

**Check your understanding.** What changes in steps 2 and 3 under `AsyncAnthropic`? The calls to `list(limit=20)` and `get_next_page()` each gain an `await`, and the remaining lines stay as written.